**Comparison: the link step and the creation step across four Claude cloud platforms**

User profiles attribute requests to end customers. Before a platform receives profile IDs, something may have to be linked to the organization that creates the profiles.

| Platform | What is linked first |
|---|---|
| Claude Platform on AWS | Nothing, if your organization on this platform creates the profiles |
| Claude Models on Google Cloud (Anthropic managed) | Nothing, if your organization on this platform creates the profiles |
| Claude Models on Google Cloud (Google managed) | Each Google Cloud project that sends user profile IDs |
| Microsoft Foundry, deployments hosted on Anthropic | The organization that holds the Foundry resource |

The first two rows share a pattern: you have an organization on the platform itself, and the profiles are created there. The exemption from linking holds only under that condition, so it doesn't cover profiles that a different organization created.

Authentication is where those two platforms diverge. On Claude Platform on AWS, you send the creation calls to that platform's base URL with its authentication, and the principal making the calls must have the user profile IAM actions. On Claude Models on Google Cloud (Anthropic managed), an API key is not the credential. You authenticate with Google Cloud credentials and go through either the latest version of the SDK client for that platform or the organization-level base URL.

At request time the two converge again. Both expect the ID in the `anthropic-user-profile-id` header, and passing the ID through the SDK's user profile argument sets that header for you.